An online retailer has started selling in several new countries. Its support manager now receives messages in languages nobody on her team speaks, and shoppers wait about half an hour for a first reply.

Intercom's Fin AI agent, an automated support agent powered by Claude, addresses both problems as Anthropic's guide "Building effective AI agents" describes it. Fin supports over 45 languages. The guide also reports that it reduced customer support response times from 30 minutes to seconds.

For the manager, the language count is the first thing to check against her list of markets, and the drop from 30 minutes to seconds is the guide's reported result to compare with her own queue. The guide presents Fin as an example of automated support at scale, used across over 25,000 customers.